**Q: Can I get the Claude Code Security Reviewer to look for problems that are particular to my organization, beyond what it checks out of the box?**

Yes. The Claude Code Security Reviewer GitHub Action (`anthropics/claude-code-security-review`), which uses Claude to analyze code changes for security vulnerabilities, has an input named `custom-security-scan-instructions`. That input adds organization-specific vulnerability categories to the ones Claude checks during the security audit. Its value is the path to a text file that lists your categories:

```yaml
- uses: anthropics/claude-code-security-review@main
  with:
    custom-security-scan-instructions: .github/custom-security-categories.txt
```

The repository's README carries a note that recommends using the Claude Security plugin's GitHub Action instead of this action.